A newer model version can raise quality and lower cost together. On Anthropic's internal defect-search benchmark, run on Claude Managed Agents without subagents, cost per run dropped 32%, 37% and 21% at `low`, `medium` and `high` effort, while mean F1 rose 3.6, 3.8 and 6.1 points at those same levels. The comparison is Claude Fable 5.2, tested ahead of its release, against Claude Fable 5.1, with effort held equal on both sides.